**My understanding is that the one-pager tool in the Chronograph GP plugin for Claude can run from an Excel model instead of live Chronograph data. Correct?**

That's correct. The `chronograph-portfolio-company-one-pager` component accepts data in either of two ways: it fetches live data through the Chronograph MCP (Model Context Protocol) connection, or it works from an Excel model that you upload. From that data it generates one-pagers, investor reports and LP quarterly updates for private equity portfolio companies, where LP means limited partner, an investor in the fund. The plugin's listing calls this agent a "GP report builder" and describes its one-pagers and LP quarterly updates as fully styled, self-contained HTML.